Suppose the web fetch tool on Claude Platform is pointed at a private address, at a page restricted by `robots.txt`, or at a link that looks as if it carries a credential the developer never supplied. Anthropic-side restrictions block these fetches. Domain filtering rules can block a fetch as well, and organization-level settings count among those rules. Both kinds of block share one error code in the tool result, `url_not_allowed`, so troubleshooting should consider the filters as well as the nature of the URL.